**A conversation about missing Claude Code sessions**

Priya had finished listing sessions through the Claude Compliance API and found fewer than she expected. She asked Tomás, who maintained the integration, to look.

"Start with how each developer signs in," Tomás said. "Claude Code usage authenticated with a Claude Console Developer API key is outside the Compliance API. So is Claude Code run through any cloud platform."

"One team uses Claude Code cloud sessions," Priya said.

"Those run on cloud infrastructure instead of the user's machine, and they are generally excluded too. There is one way in: the remote session endpoints return a Claude Code cloud session when it belongs to a project in the new projects experience, and only then."

Priya asked about local sessions, the ones on users' machines. Tomás named two exclusions. Local sessions for which zero data retention is in effect are not included. In organizations with HIPAA readiness enabled, local sessions from products other than Cowork and Claude Code are left out as well.

"And within a local session that does appear, do I see everything that happened on the laptop?"

"No. On-device activity that is never sent to Anthropic is not captured. A local file that Claude did not read is an example."

Her last question concerned an internal service that called the Claude API with an API key. Tomás explained that prompt text and model responses from such workloads are not available through the Compliance API, and neither are those from Claude Console. The exception, he added, is a flagged message that the Safety Cases API returns.